Renata administers Claude Enterprise for a logistics firm, and a new Claude product has just been announced. Her first instinct is to block out two weeks and redesign the whole deployment from a blank sheet.

She doesn't need to. When a new product arrives in Claude Enterprise, most of the existing structure carries over unchanged, because it reflects the organization's objectives and not the state of the products. Five things typically carry over: the organization boundary, the groups and roles, the governance posture, the caps and the visibility pieces.

Renata should still re-check each of those five against anything new about the product's surface, since carry-over is the typical outcome and not a guarantee. Her job is to review decisions she has already made and then run three per-product questions: who gets it, what it carries, and whether it moves risk.